A continuous improvement lead wants to measure how quickly her plant reacts when a vendor's defect reaches a customer, and she needs to know which step answers for which number.

The `supplier-escape-to-alternate-source` skill is Chain 5 of the Claude for Manufacturing plugin, and its members are `ncr-writeup`, `root-cause-capa` and `supplier-quote-request`. An escape means that parts are found at or past a customer. The chain has two metrics. Escape response time is owned by `ncr-writeup`. Time from escape to alternate-source RFQ (request for quote) issued is owned in two segments: detection and investigation by `ncr-writeup` and `root-cause-capa`, and the sourcing handoff by `supplier-quote-request`. The second metric is split because root cause analysis sits in the middle of the window and can take days or weeks, and one blended figure would hide which half moved.